**Trimming and reorganizing a Skill that Claude wrote**

A draft Agent Skill from Claude may explain things that need no explanation, such as the meaning of win rate. Ask the authoring instance to cut them from `SKILL.md`. The layout may also need work: if more tables could be added in future, have Claude move the table schema into its own reference file. These two passes are the review for conciseness and the improvement of the Skill's information architecture.